Someone who wants Claude to query behavioral analytics, session replays, or customer experience insights from Fullstory needs a connection between the two. The Claude plugin marketplace lists a plugin built for that purpose. It is called Fullstory, and its description reads: "Connect Claude to Fullstory to query behavioral analytics, session replays, and customer experience insights."